Before starting Claude Code in a very large monorepo, Wei copies a handful of files into a scratch folder and works there. He assumes that the tool would otherwise send the entire repository over the network first.

That upload doesn't happen. Claude Code runs on his machine and reads source files locally. Only the portions needed for the current task are sent to the API to generate a response, and nothing is indexed or uploaded as a whole repo. Wei can run `claude` in the real repository.

Two actions of his own do send more. If he files a report with `/feedback`, or chooses to share his session transcript after a survey, that conversation goes to Anthropic, including any code in it.